Picture two Claude Managed Agents sessions sharing one memory store (public beta, text files kept between sessions), with the first running on a self-hosted sandbox. The first agent saves a project note, and the second looks for it immediately and finds nothing. The note becomes visible once the first session's worker syncs. Should that local edit clash with what the store holds, the store's content wins. Both behaviors come from the design of `self_hosted` environments, which work on a synced local copy of the store and have no live mount.